**Q: I've run data pipelines for years, and upstream feeds always break eventually. How fresh is Twinkle Hub's data, and what happens when an agency's feed goes bad?**

According to the Twinkle Hub listing in the Claude marketplace, the data refreshes daily, and the refresh runs behind automated quality gates.

The listing names three conditions that halt the pipeline: an upstream source breaks, an upstream source returns an implausible row count, or an upstream source changes structure. In any of these cases, the listing says, "the pipeline stops rather than publish bad data." This is Twinkle Hub's own description of how it handles the government and parliamentary open data that it collects.